**`try`/`except` around computer use handlers in Python**

`try`/`except` surrounds every handler call in the Python pattern for processing calls to Claude Platform's computer use toolset, `computer_toolset_20260801`. The `except` branch makes three assignments: `content` becomes `f"Error: {err}"`, `is_error` becomes `True`, and `failed` becomes `True` so that later actions in the same turn are skipped. `handle_computer_action` is the handler you write to run each action.

```python
def run_action(block, result):
    failed = False
    try:
        result["content"] = handle_computer_action(block.name, block.input)
    except Exception as err:
        result["content"] = f"Error: {err}"
        result["is_error"] = True
        failed = True
    return failed
```

The caller checks the returned flag before running the next block.